When working out who can read the flagged messages behind Safety Cases on Claude Platform, count more than the keys created for the beta Safety Cases API. In some organizations, two other kinds of key can read them: keys with `read:org_audit` and keys with `read:compliance_user_data`. A portion of these keys extend across organizations, reaching flagged messages from each organization that falls under the key's parent organization.